**Q: I assumed I could hand our major donors the same financial risk dashboard Claude built for our board. Wouldn't they want the same numbers?**

They are looking for something different. Major donors seek impact narratives and return on investment, whereas financial health and risk indicators are what board members want. A dashboard organized around risk emphasizes the board's priorities and not the donors'.

Tell Claude that major donors are the primary audience and ask it to shift the emphasis before you finalize anything. A request could read: "Rework these visualizations for our major donors. Focus on the impact story of our programs and the return on investment." The underlying program data can stay the same while the highlighted content changes.